**Connect tokens and CAs: separate one, share the other**

Connect tokens and certificate authorities (CAs) follow different rules on a Claude Enterprise MCP tunnel that spans several clusters or hosts. Tokens are kept apart: every install of the tunnel stack gets its own, so revoking one doesn't disconnect the rest. CAs go the other way: clusters share your own CA. A tunnel holds two CAs at most and each install with a setup token adds one, so sharing preserves the room that a CA replacement needs.